**How an MCP tool describes its inputs and appearance**

To state that a weather tool needs one required string called `location`, a Model Context Protocol (MCP) server supplies a JSON Schema like this one:

```json
{"type": "object", "properties": {"location": {"type": "string"}}, "required": ["location"]}
```

That schema goes in `inputSchema`. In the 2026-07-28 specification's example, the tool is identified by the `name` `get_weather`, explained through `title` and `description`, and given images through `icons`, where each item lists `src`, `mimeType` and `sizes`. Together these fields form a tool entry in the response to `tools/list`.